**Is there a Claude plugin for marketing attribution work, covering both ads and SEO traffic?**

Yes. Attribution PPC & Organic - Automations.app is a plugin listed in the Claude marketplace at claude.com/marketplace/plugins, and it can be added to Claude from its listing. It contains 16 read-only skills. According to the listing, they cover paid and organic acquisition, attribution models, tracking QA (quality assurance), reporting reconciliation, incrementality, and channel investment. PPC stands for pay-per-click, the paid side of acquisition. Examples of the included skills are `attribution-ads-ga4` for Google Ads versus GA4 questions, `attribution-conversion-lag` for conversion lag and cohort maturity, and `attribution-executive-readout` for attribution executive summaries.